A sales operations lead at a furniture wholesaler fields the same questions from his team every week. One rep asks how to find buyers, another how to organize saved prospects, a third how the tool fits with their customer database, and the finance office asks about the subscription charges. All of it concerns LinkedIn Sales Navigator, and he wants one guide inside Claude that spans those subjects.

Khalid Saidi's Sales Navigator Guide, a plugin on the Claude marketplace, lists its coverage as "prospecting, lists, messaging, CRM integrations, admin and billing." CRM means customer relationship management, the kind of customer database the third rep asked about. Those topics match each question on his list.

The material is drawn from paraphrased notes on Sales Navigator's help articles. The plugin is independent and not affiliated with LinkedIn. He can add it from claude.com/marketplace/plugins/guide-for-sales-navigator with the Add to Claude button.